**Code execution** is the environment that skills in Claude require in order to function. When it's disabled, individually or for an organization, skills may appear greyed out or the Skills area may not be visible. On Free, Pro, Max, and Ultra plans, enable it in Settings > Capabilities. On Team and Enterprise plans, it is found in Organization settings > Plugins & skills in the "Policy" tab, so check with your organization's owner.